**Four Claude SDKs where history cleanup falls to you**

Before resending a turn in which a stream changed models midway, some applications must prune it. The blocks to omit come before the last `fallback` block (the handover marker): thinking blocks, `connector_text`, `tool_use`, and any `server_tool_use` without a result. In Python, TypeScript, and Ruby, none of these is removed automatically. In PHP, only unanswered `tool_use` blocks are, and only when the request streams, so omit the others by hand. These limits belong to each SDK's client-side refusal fallback middleware, which is in beta.